What the agent is, where it works, and one particular run of it: Claude Managed Agents gives each of these its own object. A single run is called a session. The sandbox, which several agents may have in common, is defined by an environment config. The definition of the agent itself, covering its system prompt, model, skills and tools, is kept in versions, can be used again, and is called the agent config.